A Minecraft player planning a starter house may need an idea to begin with, a design or blueprint, a plan that goes layer by layer, a list of blocks or materials, or a schematic. Requests of that kind, for a starter house or another build, are the stated use of `house-blueprints`, a component included in the House Blueprints for Minecraft plugin for Claude.